Four Opus models (5.6, 5.5, 5, 4.8), three Fable (5.2, 5.1, 5), three Mythos (5.2, 5.1, 5), three Sonnet (5.6, 5.5, 5) and Claude Haiku 5.5 add up to 14 Claude models that can take a `status: "running"` tool result on the Messages API. All 14 are available together on Microsoft Foundry (hosted on Anthropic), on both the Google managed and Anthropic managed forms of Claude Models on Google Cloud, and on the Claude API. Every other platform lists fewer models for this feature, async tools.